**I always took Claude Fable 5.1 for a minor patch on Claude Fable 5. Did it bring anything real?**

It brought both quality gains and new API features. Against Claude Fable 5, Claude Fable 5.1 (`claude-fable-5-1`) is stronger at long-running agentic coding, knowledge work with documents, spreadsheets and slides, multistep research, vision, long-context retrieval and computer use.

It adds four features:

- per-message `effort`
- turn-scoped `clear_at` system messages
- progress updates through `thinking.display: "updates"`
- content provenance

The upgrade is not drop-in. Claude Fable 5.1 also has three breaking changes: forced tool use returns a 400, thinking blocks are bound to the producing model, and editing earlier turns invalidates them. New work should prefer `claude-fable-5-2`.